Clients of a dog-grooming salon complain that the booking bot sometimes goes silent. The owner's nephew, who built it, finds the reason in the logs: Claude occasionally wrote an ordinary reply, and only messages passed to the texting function ever reach a phone.

An application like this should never receive a non-tool response, which is the case that `tool_choice={"type": "any"}` in the Claude API is meant for. The `tool_choice` parameter governs how Claude calls tools, and `any` means that it must call one of them but may choose which. For an SMS chatbot whose only channel to the user is a send-message tool, each turn then becomes a tool call rather than undelivered text.

He should run it on a model that accepts forced tool choice, such as Claude Haiku 5.5 (`claude-haiku-5-5`). Claude Opus 5.5, Claude Sonnet 5.5 and Claude Fable 5.1 reject `any` with a 400.